# Troubleshooting: Claude shows "please sign in" text and no Connect button

**Applies to:** an MCP server that uses lazy authentication as a Claude connector. Lazy authentication lets Claude call public tools right away and asks for OAuth sign-in only when it calls a protected tool.

**Symptom.** A user asks for their order history. Instead of an inline **Connect** button, the chat contains words such as "please sign in".

**Cause.** The server is refusing the call with the wrong kind of response. It is sending a tool error inside a successful HTTP response:

```http
HTTP/1.1 200 OK

{"jsonrpc":"2.0","result":{"isError":true,"content":[{"type":"text","text":"Please sign in"}]},"id":1}
```

Claude reads a `200` with `isError: true` as an application-level tool failure. It hands the error text to the model as the tool result and continues, without any authentication prompt.

**Fix.** Refuse the request at the transport level with HTTP `401` and a `WWW-Authenticate: Bearer` header. That response makes Claude pause the call, run the OAuth flow, and retry the same call. Send it from the HTTP handler before the MCP SDK runs, because anything a tool handler returns gets wrapped in a `200`.

**Related symptom: every call fails with `500`.** The example TypeScript Express server built on `@modelcontextprotocol/sdk` checks the token at the top of its `POST /mcp` handler:

```ts
const token = extractBearer(req);
const authed = await isTokenValid(token);
```

When `isTokenValid()` throws, that server answers `500`, and it does so for public tools too. Claude won't start sign-in from a `500`. Make the check return `false` for every token that fails verification, including a token issued for a different service, so that a protected call ends in a `401`.